**Deciding when the context indicator appears in VS Code**

On a default setup, the context indicator in the Claude Code VS Code extension shows up after context usage passes the halfway mark. A lower percentage brings the indicator out earlier in a conversation, and a higher one delays it. With extension v2.1.330 or newer, the number to edit is `claudeCode.contextUsageThreshold`, which starts at `50`.